**Where a rejected token surfaces once a tool is running**

Timing decides how a Claude Managed Agents session reports an authentication problem with workload authorization grants (beta, `wag` credentials). A failure while connecting produces `session.error`. If the trouble arrives during a tool call, because the MCP server turned down the token or Anthropic could not obtain a valid one, the report comes as the tool's result event. Look for `agent.mcp_tool_result` with its error flag set: `is_error`, spelled `IsError` in Go and C# and `isError` in PHP and Java.